**Am I right that clinical-note-extract leaves presence at `present` for "Rule out PE." and changes only the time-related axis?**

Yes. The example table for the clinical-note-extract skill, in Anthropic's anthropics/healthcare repository, codes "Rule out PE." as presence `present`, temporality `hypothetical`, experiencer `patient`. "Monitor for GI bleed." and "for DVT prophylaxis" share that row and get the same coding. The defaults of the three assertion axes are `present`, `current` and `patient`, so temporality is the only one that moves off default. Compare "History of DVT in 2018.", which is `present`, `historical`, `patient`. It too moves temporality alone, but to `historical`, the value for past or resolved findings.